A mobile developer opens her pull request on Monday morning and finds a long run of automated review comments. A few look like judgment calls, and she would like to see each before anything changes. On other days she simply wants everything fixed in one pass.

The qodo-pr-resolver skill in the Qodo plugin for Claude Code supports both habits. It fetches the AI-generated review comments that Qodo left on the pull request for the current branch, then lets her fix the issues in one of two modes. Interactive mode goes through them one by one, and batch mode handles them all at once. With the branch checked out, she starts it from her agent session:

```
/qodo-pr-resolver
```

For Monday's judgment calls, she picks interactive mode.